**Q: `Members.Remove` takes the group ID as its string argument, same as `Members.Add`, right? I copied my Add call to write the Remove one.**

No, and the compiler won't catch the mix-up, because both IDs are strings. In the Anthropic Go SDK, the beta methods `client.Beta.Organization.RBACGroups.Members.List` and `Members.Add` take `rbacGroupID` as their positional string, but `Members.Remove` takes `userID`, followed by an `anthropic.BetaOrganizationRBACGroupMemberRemoveParams` value.

```go
var body anthropic.BetaOrganizationRBACGroupMemberRemoveParams
// fill in body
removed, err := client.Beta.Organization.RBACGroups.Members.Remove(ctx, userID, body)
```

The call removes a member from an RBAC (role-based access control) group through DELETE /v1/organizations/rbac_groups/{rbac_group_id}/members/{user_id}. It returns `*anthropic.BetaDeletedRBACGroupMember` along with an `error`.